The Canopy build plan, `prompts/canopy/BUILD_PLAN.md` in Anthropic's archived riv2025-long-horizon-coding-agent-demo repository, specifies a JIRA-like project management app called Canopy. The repository was built for the AWS re:Invent 2025 demo. Among its workflow rules, the plan covers transitions, meaning the moves an issue makes from one status to another. Its wording is "By default, any status can transition to any other." Since the default statuses are To Do, In Progress, In Review and Done, an issue could go from To Do directly to Done under that default.